**Briefing: The 128 MB Request Limit on the Native Claude API**

Anthropic raised the maximum size of a single request to two of its interfaces, the Messages API and the Token Counting API. On the native Claude API, a request to either one can now be up to 128 MB. The previous ceiling was 32 MB, so the new allowance is four times the old one. Anthropic announced the change in its changelog under the title "Messages API requests can now be up to 128 MB."

**Who benefits**

Anthropic names two kinds of workload. The first is the long agent conversation. The second is the request that carries many images or documents. In both cases, Anthropic says, the request is now less likely to need trimming first, meaning that a developer is less likely to have to cut material out before sending it. The claim is one of likelihood: a request can still grow too large.

**What happens at the ceiling**

A limit still exists. A request to the Messages API or the Token Counting API that goes past 128 MB on the native Claude API returns a 413 `request_too_large` error. A developer who sees that error has sent more than the limit allows and needs to bring the request down to 128 MB or less.